**Briefing for code reviewers: Python MCP servers built to the mcp-builder standard**

The Python guide in Anthropic's mcp-builder skill sets code expectations for MCP servers. A reviewer can check a submission against them in four passes.

*Shared code.* The guide says an implementation "MUST prioritize composability and code reuse." Look for reusable helper functions for operations that several tools need, a shared API client for HTTP requests, error handling centralized in utility functions, business logic extracted into functions that can be composed, and common code for selecting and formatting markdown or JSON fields.

*Duplication.* The rule is blunt: "NEVER copy-paste similar code between tools." Similar logic that is being written for a second time should be extracted into a function. Pagination, filtering, field selection and formatting are named as operations to share, and authentication and authorization logic belongs in a central place.

*Typing and validation.* Every function parameter and return value should carry a type annotation. All input validation should be defined in Pydantic models, and hand-written checks should give way to Pydantic constraints.

*Python style.* Error handling should name specific exception types, such as `httpx.HTTPStatusError`, rather than the generic `Exception`. Resources needing cleanup should be opened with `async with`. Imports should be grouped as standard library, third-party and local, and module-level constants written in UPPER_CASE.

Beyond the code, the guide's Strategic Design checklist adds points about what an agent receives. Response formats should optimize for agent context efficiency, human-readable identifiers should appear where appropriate, and error messages should steer agents toward correct usage.